# Which Google Cloud offering is it?

A consultant is writing a migration plan for a museum whose audio-guide scripts are drafted with Claude Opus 4.5 on Google Cloud. She is about to type in the January cutoff she saw quoted, then wonders whether it applies to her client.

That depends on who manages the offering. Anthropic's November 23, 2026 deprecation notice gives January 22, 2027 as the Opus 4.5 retirement date for Claude Models on Google Cloud (Anthropic managed), along with the Claude API, Claude Platform on AWS, and Microsoft Foundry. Claude Models on Google Cloud (Google managed) and Amazon Bedrock set their own schedules, so dates on those two can differ. Bedrock already shows this: AWS lists May 23, 2027.

She first asks the museum whether it uses the Anthropic managed or the Google managed offering. Only for the former can she rely on January 22, 2027.